A part of a client review prep document marked pending means two conditions were met: the system that should have supplied the data was unavailable, and the advisor could not provide it either. Inventing figures to fill the space is prohibited, whether they are client details, probabilities from a financial plan or performance numbers. Claude is given this rule by the `/pre-meeting` skill in Claude for Financial Advisors, a plugin published by Anthropic.